**The returns fold in the single-agent-loop-kit support-desk run was tested on claude-opus-5 against the baseline, right?**

Yes. In the example run recorded in Anthropic's repository anthropics/single-agent-loop-kit, the v1 variant, which folded the returns subagent into the main agent, was made on the branch `fold-returns`. It was run on 2026-10-08 with `KIT_MODEL=claude-opus-5` and `--reps 2`, meaning two repetitions per variant. The comparison was with the baseline, which is the support-desk system as it started. Scoring covered the twelve tasks the eval had at that time, t01 to t12; tasks t13 to t19 were added afterwards and were not part of the run.